**Q: I finished setting up the second install with our new certificate option. Do the extra Docker Compose hosts on my MCP tunnel pick up the change automatically?**

They don't. Added Docker Compose hosts on a Claude Enterprise MCP tunnel still use the first install's certificate authority (CA) after the second install is running, so you move them yourself. Begin once the second install has passed the setup page's tool call test.

For each host, remove it using that host's own name and directory, then add it again from the second install, which is now the first host. Do this before removing the first install, if it's still there. An Owner revokes the old CA only if nothing else uses it.